The `instructions` field carries session-specific guidance about one memory store attached to a Claude Managed Agents session. Memory stores are a public beta feature: collections of small text documents that persist across sessions. The text supplements the store's own `name` and `description` and holds at most 4,096 characters. The field is optional and sits inside the `memory_store` entry of the session's `resources[]`, shown here in Python with an existing `store`.

```python
{
    "type": "memory_store",
    "memory_store_id": store.id,
    "instructions": "User preferences and project context. Check before starting any task.",
}
```